**What are the Claude API usage tiers, and what happens when I outgrow the top one?**

There are three, and your tier determines your rate limits, which affect how many requests you can make. Start has entry-level limits for getting started. Build raises them for growing applications. Scale has the highest standard limits and is intended for production workloads.

No standard tier sits above Scale. If your traffic needs more than Scale allows, contact Anthropic's sales team at https://claude.com/contact-sales, which also handles custom pricing arrangements. Custom rate limits are among the things enterprise customers can arrange.